When Anthropic has verified the identity of a plugin's developer, the Claude marketplace shows that plugin with a developer tier of Verified. One plugin carrying this tier is a tool for business and marketing proposals, contracts, client documents and e-signature preparation. Its developer is Automations.app, and its marketplace name is "Proposal & eSign Proposals - Automations.app".